Anthropic's page for the Claude Team plan for scientists quotes a customer from an academic research group on how the team used Claude. In the customer's words, "'I figured out how to do [insert X] with Claude' has become a frequent refrain in discussions with my team." The customer added that Claude was enabling the group to acquire new skills and to accomplish analysis tasks far more quickly.